**Tracing three memory edits through a worker shutdown**

Suppose an agent in a Claude Managed Agents (beta) session runs on a self-hosted worker, the process on your infrastructure that claims sessions and runs their tool calls. A memory store is attached, and its directory sits under `/mnt/memory/`. Since the last sync, the agent has created one memory, edited a second and deleted a third. Now the worker goes down.

| Unsynced edit | Worker is canceled | Process is killed |
| --- | --- | --- |
| New file | Uploaded | Lost |
| Changed file | Uploaded | Lost |
| Deletion | Not sent, so the memory stays in the store | Lost |
| Store directory on the host | Removed | Left behind |

The canceled column exists because a canceled worker shuts the running session down before exiting, as it does when that session is stopped. The deletion row is the exception to remember: this final upload carries no deletions. The third memory is gone from the store only if an earlier sync already deleted it there.

A killed process performs no teardown at all, and what follows depends on where it ran. On a long-lived host, delete the leftover store directory before the next session that attaches that store. A sandbox that served this one session and is being thrown away requires nothing.

Two steps put a shutdown in the canceled column. First, confirm that SIGTERM and SIGINT actually cancel the worker. Second, stop it with SIGTERM and delay any hard kill until it has had time to end an in-flight tool call and upload the changed files.